**Follow-up requests after a Cowork reconciliation**

Claude Cowork supports further work once a bank reconciliation is finished. One follow-up is a formal reconciliation report for the user's records or auditor: "Create a reconciliation summary document I can save for my January records." Another is an analysis of adjustment patterns: "Which expense categories needed the most adjustments? Are there patterns I should address in how I record transactions?" The second identifies recurring issues in how transactions are recorded so the root cause can be fixed.